**I just disabled model training on my Claude Max account. What happens to the conversations I have from now on?**

Anthropic won't use them for future model training. Once a user of a consumer plan such as Claude Free, Pro or Max turns off the model training setting, labeled "Help Improve Claude", new chats and new coding sessions are excluded from future training.

One exception remains. If Anthropic's safety classifiers flag a conversation, it may still be used to improve internal trust and safety models, detect harmful content, enforce Anthropic's policies, or advance its safety research, even though the setting is off.